A developer who drops from Max to Pro partway through a billing cycle may wonder whether the Claude API balance that came with the subscription disappears that day. It doesn't. Whatever was already granted can still be used until it expires, but nothing further is deposited. The same outcome follows a cancellation or a refund. This is how the monthly API credits for Max, Ultra, and Team plans behave when a subscriber leaves eligibility: future grants stop, and existing ones run out their normal term.